# Decision guide: sizing the skills your MCP server publishes

This guide is for server authors using SEP-2640, the MCP Skills Extension proposal (created 2026-04-23, Final). Check the current MCP specification for requirements changed after finalization. Each skill your server publishes has an entry whose `resources` field is either an array of the skill's files or the string `"dynamic"`.

| Limit | Value | How it is counted |
| - | - | - |
| Resources per skill | 512 entries | Entries in `resources`, including `SKILL.md` |
| Total file size per skill | 16 MiB (16,777,216 bytes) | Sum of `size` across `resources` |

**Your skill is at or under both limits.** Conforming hosts MUST support skills of this size, including one with exactly 512 entries or exactly 16,777,216 bytes.

**Your skill exceeds one of them.** Servers SHOULD NOT serve such a skill. Hosts MAY support larger skills, but no conforming host is guaranteed to be able to load one. Going over either limit is enough to lose the guarantee.

**Your skill's content is generated, so stable digests cannot be published.** The server MUST set `"resources": "dynamic"`. Hosts MAY decline these skills, and you SHOULD expect that some will. The entry gives a host nothing to count, so a host that does load the skill applies the 16 MiB limit to the content it actually retrieves and MAY stop loading once that total is reached.

**You have a very large number of skills.** Neither limit restricts this. Both bound a host's exposure to one skill, and they do not state how many skills a server may serve or a host must accept. Listings may be arbitrarily large, which is one reason hosts fetch files only on demand.